Removing the eligibility mark is how a platform on Claude Platform finishes ending Enterprise Frontier Safeguards (EFS) for a customer while keeping that customer's user profile. It applies to customers who won't be served with zero data retention (ZDR), and it comes after their traffic has been moved off EFS. There are two ways to do it: turn off **EFS eligible** on the user profile in the Claude Console, or remove the mark with the API. The API request for EFS is the same as the one documented for ZDR.